An on-call engineer has spotted a release that went out just before checkout slowed down, and she is tempted to search the log for anything that looks alarming. In Anthropic's "Ship Your First Managed Agent" workshop, part of the anthropics/cwc-workshops repository, the `incident-triage-runbook` skill sets a different sequence for this moment on its fictional e-commerce stack.

When a deploy lines up with the change in `p99_latency_ms` or `error_rate`, the agent pulls that deploy's diff and reads it. It checks the code change against the runbook's list of known failure patterns, headed "Things that have burned us", which includes items such as a new query with no index. Only after that does it search the log. The runbook words the rule this way: "Then grep the log to confirm. Don't grep to fish." The log tests a hypothesis that the diff has already supplied.